Some RBAC Groups are off limits to API deletion in a Claude Enterprise organization. If an identity provider provisioned the group and a directory is currently connected, the Claude API's Delete RBAC Group endpoint (a beta endpoint, `DELETE /v1/organizations/rbac_groups/{rbac_group_id}`) is unable to remove it. Both conditions matter: where the group came from, and whether the directory connection is in place. Groups of this kind are recognized by their source type, which is `"scim"`.